**OAuth for SSE and HTTP MCP servers in Claude Code plugins**

OAuth authentication for a plugin's SSE (Server-Sent Events) or HTTP Model Context Protocol (MCP) server is handled automatically by Claude Code, according to the plugin-dev plugin's mcp-integration skill. The configuration needs only `"type"` and `"url"`:

```json
{
  "type": "sse",
  "url": "https://mcp.example.com/sse"
}
```

The user authenticates in the browser on first use, and no additional configuration is needed.